Back from two weeks of leave, Yusuf, the account owner at a media company, wants a quick list of company-wide changes instead of asking finance and IT separately.

The Claude Compliance API's activity feed includes organization-level types he can filter on:

- `org_capability_grant_added` and `org_capability_grant_removed`: a capability grant was added to or removed from a workspace, a role, or a cloud account linked in the Verification Portal.
- `org_analytics_api_capability_updated`: the analytics_api capability was enabled or disabled.
- `org_ban_appeal_submitted`: a member asked Anthropic to review a ban on the organization.
- `org_bulk_delete_initiated`: organization bulk deletion began.
- `invoice_collection_method_updated`: the invoice collection method changed.
- `managed_organization_setup_completed`: setup of a managed (AWS Marketplace) organization finished.

```http
GET /v1/compliance/activities?activity_types[]=org_capability_grant_added&activity_types[]=org_bulk_delete_initiated&activity_types[]=invoice_collection_method_updated
```